**Q: New admin here. What's the click path for authorizing a Claude connector for my whole organization?**

You're setting up Enterprise-managed auth, available on Claude's Team and Enterprise plans. In the settings it is labeled Managed authorization.

1. Go to Organization settings > Connectors and select the connector.
2. On the Configuration tab, click "Set up" next to Managed authorization.
3. On the Connect step, choose an Identity source: IdP-managed (your identity provider signs users in) or Claude-issued (beta; Claude signs them in).
4. On the Roles step, select who should get the connector automatically.
5. On the Scopes step, choose which permissions Claude can request when members connect.
6. Click "Save & turn on."